The platform team at a comic-book distributor syncs everything through Argo CD. Its developer needs to maintain the connector between Claude and the release-calendar server, but some maintenance steps are written only for Helm and Docker Compose.

For a Claude Enterprise MCP tunnel managed with Argo CD or `kubectl apply` (including Kustomize), the Helm instructions apply wherever the tool has none of its own. Unless a step says otherwise, Helm commands use `values.yaml` and the name `mcp-tunnel`, and an install with another install name substitutes that name. Reading the server certificate's expiry date, for example, uses the Helm command:

```bash
kubectl -n mcp-tunnel get secret mcp-tunnel -o jsonpath='{.data.tls\.crt}' | base64 -d |
  openssl x509 -noout -enddate
```

One exception matters: `kubectl apply` installs use your own server certificate, so they skip the renewal check and you renew it yourself.